While reviewing a colleague's launch script, Amara notices that the encryption passphrase for a containerized debugging tool is typed directly into the command line that starts it. She wants a less exposed way to hand it over.

The tool is the MCP Inspector (v2) in Docker, and the script passes the key that encrypts its `secrets.json` file like this:

```
-e MCP_INSPECTOR_SECRET_KEY=…
```

A key passed as an environment variable in this way is visible to anyone who can run `docker inspect` or `docker exec`. The recommended form is to deliver the key as a file, using a Docker or Compose secret, and to point `MCP_INSPECTOR_SECRET_KEY_FILE` at that file.

Amara should remove the old variable when she adds the new one. If both key variables are set, the Inspector's secret store refuses to read or write.